**Settings for turning off web search and Claude in Chrome**

**Organization settings > Capabilities** and **Organization settings > Claude in Chrome** hold two controls that Team and Enterprise owners can use alongside Claude Cowork's network settings. The first page is where web search can be turned off for Cowork and Chat. The second is where Claude in Chrome can be turned off. These controls matter because network egress permissions apply to neither web search nor Claude in Chrome.